Imagine a nightly job that calls the Claude Messages API in a workspace whose customer-managed encryption key (CMEK) is disabled. Its requests fail with a 400 status. Turning the key back on the next morning doesn't replay them, since requests that failed while the key was disabled aren't retried, so the job has to send that work again. The error code that identifies these failures is `cmek_key_disabled`.